No AWS keys appear in the Rust program below, yet it prints a reply from Claude Opus 4.6 on Amazon Bedrock (`bedrock-runtime`). The default AWS credential providers supply them, for example from `~/.aws/credentials` or the `AWS_ACCESS_KEY_ID` and `AWS_SECRET_ACCESS_KEY` variables. Because the model is numbered 4.6 or lower, the version header must be set. The Anthropic Rust SDK entry point that uses those providers is `bedrock::ClientBuilder::from_env()`.

```rust
use anthropic::{
    platforms::bedrock,
    types::messages::{MessageCreateParams, MessageParam},
};

#[tokio::main]
async fn main() -> anthropic::Result<()> {
    let client = bedrock::ClientBuilder::from_env()
        .region("us-west-2")
        .default_header("anthropic-version", "bedrock-2023-05-31")
        .build()?;

    let question = MessageParam::user("What is a tide pool?");
    let params = MessageCreateParams::builder()
        .model("global.anthropic.claude-opus-4-6-v1")
        .max_tokens(256)
        .messages([question])
        .build();
    let message = client.messages().create(params).await?;
    println!("{}", message.text());
    Ok(())
}
```